**My `default:` case only says "unknown error"**

*Bit embarrassing: my Go wrapper for the Claude API handles 404 and 429 nicely, but anything else logs "unknown error" and I can't trace it afterwards. What can I pull out at that point?*

Two fields on the unwrapped `*anthropic.Error` fill that gap. `apierr.StatusCode` gives the HTTP status and `apierr.RequestID` gives the request ID.

```go
var apierr *anthropic.Error
if errors.As(err, &apierr) {
    switch apierr.StatusCode {
    case 404:
        // bad model ID / resource
    case 429:
        // back off and retry
    default:
        fmt.Println(apierr.StatusCode, apierr.RequestID)
    }
}
```

Both belong to `apierr`, not to the plain `err` that `client.Messages.New` returned, so read them only after `errors.As` has succeeded. Statuses such as 400, 401, 500 or 529 will all reach this `default` until you give them their own case.